**Q: What URL goes in the connector for a Claude Enterprise MCP tunnel? The server's internal address?**

No, use an address on the tunnel domain. Every MCP tunnel has one, such as `abc123.tunnel.anthropic.com`. The tunnel stack running in your network has a route to each Model Context Protocol (MCP) server, and the route points to that server's internal HTTP or HTTPS URL. The name you give a route becomes a subdomain of the tunnel domain.

Combine the route name, the tunnel domain and the server's path. For a route named `docs` and a server path of `/mcp`, the connector URL is:

```
https://docs.abc123.tunnel.anthropic.com/mcp
```

The internal URL belongs in the route, and the tunnel address belongs in the claude.ai connector.